**Self-hosted Claude Managed Agents, `runc` sandboxes, GKE. Supported?**

No. Running sandboxes under `runc`, the standard container runtime, requires a cluster outside Google Kubernetes Engine (GKE). The sandbox values file, `cma-values.yaml`, must have its `platform` value set to `eks`, `aks`, or `generic`. An install on Amazon EKS, for example, would use:

```yaml
platform: eks
```

Choosing `runc` waives only one prerequisite, the sandboxed runtime (gVisor or Kata). In every other respect, the cluster still has to satisfy the requirements that self-hosted Claude Managed Agents sets for other clusters, meaning those outside GKE.